A to-do item that spans multiple tools, involves a sequence of steps, or calls for real work on the computer makes a good first assignment for Claude Cowork. Handing it over takes two inputs: a working folder, chosen with Work in a folder in the chat bar, and a description of the desired result. If files on the computer are involved, the Claude desktop app is the place to run it.